**Briefing: flaws in reference images for QuickDesign videos**

The QuickDesign plugin's skill has Claude create banana edits, which are image edits made with Nano Banana (nano-banana-2 in the skill's sample plan), as references for Seedance video. It deals with anatomical flaws through a self-check of about 5 seconds, and with mismatched intent through user approval.

| Area | What Claude checks |
|---|---|
| Hands | Five fingers each, wrists joined to forearms, natural curl, nothing doubled or floating |
| Eyes | A matching pair, pupils intact, brows symmetric |
| Ears | Two, symmetric, jewelry matching |
| Mouth | Natural shape, lips undistorted, teeth unbroken |
| Held objects | Logical contact points, no phasing through |
| General | No extra arms, doubled features, floating limbs or surreal artifacts, unless explicitly requested |

Three common failures have fixes that need no major prompt rewrite:

- **Extra digits or an extra hand:** add the guard clause "exactly five fingers per hand, no extra digits, anatomically correct hands and wrists."
- **A prop that floats:** describe the contact with explicit verbs, as in "palm wrapped around the heel, fingers gripping the toe".
- **A severed wrist on a held object:** change to a two-hand pose, "both hands cradling the X". The skill says banana renders two-hand grips far more reliably than single hands that are partially occluded.

Intent is a separate matter, and the skill illustrates it with a production example. A mom-selfie hook segment was edited in third-person framing, although the user wanted the actual selfie point of view, with the camera as the phone and the mom looking at the viewer. The edit was auto-chained into Seedance with no approval gate, and about 360 credits went to the wrong framing. The skill cites the case as a reason that Claude shows each edit and waits for the user's approval before running Seedance.